devextreme-chat, a skill in DevExpress's Dx Devextreme plugin in the Claude marketplace, helps developers use the DevExtreme Chat component. That component is identified as dxChat. The skill is intended for questions on subjects such as Chat configuration, rendering messages and managing users, and it covers Angular, React, Vue, jQuery and ASP.NET Core Controls.